sankey-diagram-maker is one of the components included in Pagespool's Sankey Diagram Maker plugin in the Claude marketplace. Its description says to use it when someone wants to see where something comes from and where it goes, either as a Sankey diagram or as a flow chart of amounts. The description offers a household budget, traced from income to spending, as an example.